**One astronaut, two names**

"Edwin Aldrin" and "Buzz Aldrin" are the same person, yet both appeared among the raw entities when `claude-haiku-5-5` extracted from six Wikipedia summaries about Apollo, one document at a time. Separate documents name the same thing differently, and a graph built straight from that output would split one concept across disconnected nodes. Merging such variants is called entity resolution, and it follows extraction in the Claude Cookbook guide "Knowledge graph construction with Claude".